**Testing a `PreSkillShellCommand` hook (Claude Code)**

A `PreSkillShellCommand` hook (Claude Code v2.1.332 or later) runs before shell commands injected while a skill loads. To test one that runs the blocking script `block-rm.sh` on macOS or Linux, create `.claude/skills/hook-test/SKILL.md` with this single line:

```
!`echo 'rm -rf'`
```

The command is read-only, needs no approval and deletes nothing. Start a session in the terminal and type `/hook-test`. The expected message is:

```
Not run in /hook-test: echo 'rm -rf' (blocked by hook: Destructive command blocked by hook)
```